A bakery owner reaches the first week of May wanting three things: April's books squared against her card payments, a look at how much cash is coming, and a package to hand to her accountant. The close-month skill in Anthropic's small-business plugin (GitHub repository anthropics/knowledge-work-plugins) covers all three as a chain of three other skills. First, month-end-prep reconciles the ledger against every connected payment processor and writes the P&L (profit and loss) narrative. Second, cash-flow-snapshot refreshes the 30/60/90-day forecast from the newly closed numbers rather than raw ones. Third, report-builder publishes and distributes the close packet. The order is fixed: close, then forecast off the closed books, then publish. The skill states it directly: "The ordering is the product."